**Seconds versus minutes**

Seconds for TypeScript and minutes for cargo explain why two Anthropic engineers treated compilation differently in their Claude Code migrations. The fast check let Mike Krieger include it in each translation loop, while the slow one led Jarred Sumner to exclude it from Bun's loop until the following step. Language and migration size can often cause that compile step, step 4, to merge into step 3. Anthropic's July 2026 article groups compile, run, and match behavior (steps 4 to 6) because they use one loop architecture and call for progressively less human judgment. The underlying choice is where the compiler sits.